Priya's governance team at a consulting firm reviews email and collaboration data in Mimecast every day. The firm has adopted Claude Enterprise, and she does not want to train her reviewers on a separate screen just for AI chats.

She doesn't have to. Mimecast's Governance, Compliance & Insights (GCI) platform integrates with the Claude Compliance API, the interface through which security and compliance tools receive Claude activity. It brings Claude Enterprise conversations into the same governance and compliance experience that the team already uses for email and collaboration data, with no new interfaces or workflows required.

Setup has two steps. First, the organization's Primary Owner enables the Compliance API from Organization settings > API, and an access key is created there; an Owner can create one limited to their own organization. Second, Priya connects the instance to Mimecast by following the Mimecast setup guide.